**Lots of tools, most rarely called. Best way to handle them without wrecking prompt caching on the Claude Messages API?**

Declare every tool up front and mark the rarely used ones `defer_loading`, as Anthropic recommends. Deferred tools stay out of the cached prefix and are appended to the conversation only when Claude looks them up with tool search, so the cache is preserved. The care is needed because the Claude Messages API assembles the prompt in a fixed order with tool definitions rendered at the top. Any change to a tool definition breaks the prompt cache, and that includes definitions that reorder themselves between requests.